**Is `version` only for custom skills in Managed Agents? And what happens if I omit it?**

It isn't limited to custom skills. In a Claude Managed Agents skill reference (an entry in the `skills` array of the beta `client.beta.agents.create()` call), `version` works on both pre-built Anthropic skills and custom skills. It accepts `"latest"` or a specific version number. The field is optional on both kinds, and leaving it out gives you `"latest"`. These two Python entries are therefore equivalent:

```python
{"type": "anthropic", "skill_id": "xlsx"}
{"type": "anthropic", "skill_id": "xlsx", "version": "latest"}
```

Supply a specific version number when you want the agent to use that particular version of the skill, whichever `type` it has.